At Omar's company, developers start Claude Code by typing `mytool`, a wrapper script he wrote. When a session ends, the terminal suggests `claude --resume <session-id>`, and colleagues paste that line and skip his wrapper entirely. He has been reminding people in chat to swap the first word.

Claude Code v2.1.323 or later lets the wrapper fix the hint. Inside the script, he sets `CLAUDE_CODE_RESUME_HINT_COMMAND` to the name people type:

```bash
export CLAUDE_CODE_RESUME_HINT_COMMAND=mytool
claude
```

A local session now prints `mytool --resume <session-id>` at exit. The name has to match the pattern `^\w[\w-]*$`, and Claude Code ignores one that doesn't, such as a name containing a space or a slash. A settings file's `env` block is no substitute for the script, because the variable is ignored there.